Does filling most of a very large prompt trigger a surcharge on the Claude API? On Claude Mythos Preview and on Claude 4.6 and later models other than Claude Haiku 5.5, it does not. Each token of a 900k-token request is billed at the rate that a 9k-token request pays. A team that caches a long document or sends long prompts as a batch also gets the usual prompt caching and batch processing discounts at any length. This is how long context pricing works for these models: the full 1M token context window at standard pricing.